**Isn't context editing just another name for compaction?**

*I've been treating them as one thing and was going to pick `compact_20260112` as my context editing strategy.*

They are two different features of the Claude API. Context editing prunes: it clears old tool results or thinking blocks, and the cleared content is removed with nothing put in its place. Compaction summarizes. The identifiers differ too. Context editing has two strategies, `clear_tool_uses_20250919` and `clear_thinking_20251015`, under the beta `context-management-2025-06-27`. The type `compact_20260112` is neither of those. It belongs to compaction and goes with the beta `compact-2026-01-12`. If you want stale output gone, choose a context editing strategy. If you want earlier material condensed into a summary, compaction is the feature to use.